A batch job that has to generate more than 128K tokens in one response limits model choice. Claude Haiku 5.5 can produce up to 300k output tokens on the Message Batches API, as can Claude Sonnet 5.5, Sonnet 5, Sonnet 4.6, Opus 5.5, Opus 5, Opus 4.8, Opus 4.7 and Opus 4.6. Of the latest four models, Fable 5.2, Opus 5.6 and Sonnet 5.6 are absent from that list. The higher limit is a beta feature, turned on with the `output-300k-2026-03-24` beta header.